**Conversation history segment: altering versus appending (Claude prompt caching)**

The conversation history segment is the last of four in a Claude Messages API prompt that has `cache_control` breakpoints on tools, instructions, RAG documents and conversation. What gets reused depends on how the conversation changes:

- Altering the conversation, with tools, instructions and documents identical, reuses the first three segments.
- Appending a new turn without touching earlier content reuses all four segments.

On Claude models with preserved thinking, a request that edits earlier content and sends thinking blocks back can get a 400 error.